Before launch, the developer of a weather-history explorer drafts a capacity plan. Station archives will be stored once with Anthropic and analyzed many times by Claude through the code execution tool. Most archives are around 80 MB, one is 700 MB, and three internal teams will add more each month.

The Claude Files API suits this store-once pattern: each upload returns a `file_id` that later Messages requests reference, in a `container_upload` block for datasets. Two limits shape the plan. A single file can be at most 500 MB, so the 700 MB archive has to be split into smaller files before upload. Total storage is 1 TB for each organization, so the three teams draw on one shared allowance if they belong to the same organization.

Files persist until they are deleted or expire, so the plan should include removing old archives with `DELETE /v1/files/{file_id}`.